The zoom-cobrowse-sdk skill, part of the partner-built Zoom plugin in the anthropics/knowledge-work-plugins GitHub repository, describes the most common production flow for the Zoom Cobrowse SDK as customer first, agent second. The customer is the user who shares a browser session and has `role_type=1`. This role starts the session in three steps: the backend creates or records the session, the backend returns a customer JWT (JSON Web Token), and the customer SDK starts and receives a PIN. The skill calls this the flow most teams implement first.